**Decision guide: outcome, process, or reflection for an AI Fluency assignment?**

Among the assignment types presented in Claude Academy's Teaching AI Fluency course are outcome-based, process-based, and reflection-based assignments. An educator may concentrate on one of them or use a combination.

**Begin with the rubric.** The course's "Assignment Architecture" exercise has the educator refer to the rubric they have already created and the competencies it emphasizes. The educator then talks with an AI about which type of assignment or component would best let students demonstrate those competencies, and explores where the assignment fits within the broader course structure.

**Choose outcome-based work when you want students to produce something.** These assignments focus on products, yet the products reveal how skilled a student is at collaborating with AI. Students might improve AI outputs or compare different AI systems.

**Choose process-based work when you need to see the decisions.** A student's decision-making during AI collaboration is normally invisible, and documentation makes it visible. Annotated chat logs and recorded narrations are two forms this documentation can take.

**Choose reflection-based work when the goal is metacognitive awareness,** which is a student's awareness of their own thinking. Learning journals and personal policy statements belong to this type. One caution applies: reflection assignments need variety, or students experience fatigue.

**Combine types when a single one doesn't cover the rubric.** If the rubric emphasizes both the quality of a product and the decisions behind it, an outcome-based component such as an improved AI output can be paired with a process-based component such as an annotated chat log.